**Q: I assumed that once the initiating-coverage skill finishes company research, it has Claude roll straight on into the financial model. Is that how it works?**

A: No. The initiating-coverage skill in anthropics/financial-services, which builds equity research initiation reports through five tasks, states in capitals: "THIS SKILL OPERATES IN SINGLE-TASK MODE ONLY." It tells Claude to execute exactly one task per user request, deliver that task's outputs and confirm completion. Claude is then to wait until the user explicitly requests the next task. The rules forbid chaining multiple tasks together automatically, and they also forbid assuming that the user wants to proceed. After company research (Task 1) is delivered, financial modeling (Task 2) starts only when you ask for it.